Overnight, a campground's reservation assistant died with a traceback. A guest had asked for a site number that doesn't exist, the booking function raised an exception, and the Python process running the Claude conversation stopped.

The fix on the Claude API is to catch the exception and report it as the tool's outcome. A `tool_result` block is the reply to Claude's `tool_use` request (`block` below), and `is_error` marks it as a failure. `run_tool` is the campground's own dispatcher.

```python
try:
    result = run_tool(block.name, block.input)
    tool_results.append({
        "type": "tool_result",
        "tool_use_id": block.id,
        "content": json.dumps(result),
    })
except Exception as exc:
    tool_results.append({
        "type": "tool_result",
        "tool_use_id": block.id,
        "content": str(exc),
        "is_error": True,
    })
```

`str(exc)` passes along the error message, and `tool_use_id` still matches the call. The agent loop continues to its next `client.messages.create()` request instead of crashing.